Anthropic's single-agent-loop-kit scores every change on the same eval before and after, so its plan takes stock of the evals early, during step 1. Each eval is listed with what it measures and what to do with it. The plan also names the main metric, notes the gaps noticed, and lists the chains that have no task, which come from `chain_coverage.py`. All of this is written in the Evals section of the kit's `skill/templates/PLAN.md` template.